The Batch API applies a 50% discount to Claude Fable 5.2, and the discount covers input and output alike. Base pricing for the model is $8 / MTok for input and $40 / MTok for output, where MTok means one million tokens. Halving those figures gives $4 per million input tokens and $20 per million output tokens for batch requests.